Priya, a coder at a family medicine clinic, ran a test office visit through the Claude for Healthcare plugin. The procedure codes came back marked as pending verification, and she wanted to know why and what to do with them.

Her environment had no `cpt_codes` connector configured. In that case the plugin's `procedure-coding` skill proposes CPT codes from model knowledge and flags them as pending verification against the user's licensed CPT source. The skill's README describes this as the same posture as the standalone `cpt` skill. The background is licensing: CPT descriptors are AMA-licensed, so no CPT data ships with the skill or its connector by default.

Priya's next step is to check each flagged code against her clinic's licensed CPT source. The fallback covers CPT only, since the README says HCPCS Level II codes are not proposed from memory. The plugin as a whole is experimental.